**Counting newly set up channels by status code doesn't work**

A job that counts each `200` as a newly set up Slack channel can overcount in Claude Tag, because a channel that was already set up produces the same code. For such a channel, the settings in the request are applied, the remaining settings stay unchanged, and the channel is returned. The request identifies its target by Slack's own workspace and channel IDs, both required. This is how Set Up Slack Channel behaves in the Claude Tag API, a beta open only to Claude Enterprise organizations.